Four kinds of value can serve as the request parameters when Go code posts to an endpoint that the Anthropic Go SDK doesn't type. A reader qualifies (`io.Reader`), as do a byte slice (`[]byte`), any `encoding/json` serializable object, and a "...Params" struct from the library. Whichever you choose goes third in the argument list, after the context and the path and before the pointer to the result. That position is `params` in `client.Post`, whose returned `err` should be checked.

```go
params := []byte(`{"my": "object"}`)
var result *http.Response

err := client.Post(context.Background(), "/unspecified", params, &result)
if err != nil {
	fmt.Println(err)
}
```